**When is `mcp_oauth` the right kind of vault credential?** *I spotted the name while setting up `anthropic_beta_vault_credential` in the Anthropic Terraform provider. So far I've always used long-lived tokens because they're simple, and I don't know whether to switch.*

Pick it whenever the service on the other end supports OAuth. In that case an `mcp_oauth` credential with a refresh token is preferred over a long-lived static token. The preference is conditional on OAuth support, so check each service that your agents reach through an MCP server and switch the ones that offer it.

Whichever kind you use, the credential's `mcp_server_url` must be the same URL as the agent's `mcp_servers` entry, because the API matches the two by URL alone.